Deleting a member is the wrong call when the goal is only to log them out wherever they are signed in, because `DELETE /v1/organizations/users/{user_id}` ends their place in the Claude Enterprise (claude.ai) organization. The Admin API has a separate endpoint that keeps the person as a member:

```
POST /v1/organizations/users/{user_id}/sign_out
```

This endpoint is in beta, and like other member `POST` requests it requires `write:members` on the Enterprise Admin API key.